The API wrapper of a customer support chatbot built with Claude is a simple layer developed around the existing code. A framework such as Flask or FastAPI can turn that code into an HTTP service; these two are examples and not a requirement. One possible design has the service accept the user input and return the Assistant response in its entirety. The service could also offer Server-Sent Events (SSE), caching and context retention.